**With `baseRef` set to `"head"`, whose HEAD does Claude Code use if I'm already in a worktree?**

I usually work inside a linked worktree, not the main checkout, and the two are on different commits.

Claude Code uses the `HEAD` of the linked worktree you're in. The `worktree.baseRef` setting decides which ref new worktrees branch from, and its `"head"` value means the current local `HEAD`. Inside a linked worktree, that resolves to the linked worktree's own `HEAD`, not the main checkout's.

```json
{
  "worktree": {
    "baseRef": "head"
  }
}
```

So a worktree created from there starts at the linked worktree's commit. This applies only to `"head"`; the default, `"fresh"`, branches from `origin/<default-branch>`.